A federation rule in Workload Identity Federation decides which tokens Anthropic exchanges for Claude API access by matching their claims. For Azure workloads authenticated by Microsoft Entra ID, create one rule for each managed identity instead of one rule that authorizes several. Keeping them separate means you can revoke a single workload's access while the other workloads carry on unaffected.